How much power does a person really have to shape a career? How can someone build themselves when nobody is offering to do it, and become coachable enough to grow from hard moments? These questions come together in the idea of being the Directly Responsible Individual, or DRI, for one's own career. That idea is the subject of "DRI-ing Your Career," a webinar on claude.com dated October 13, 2026, whose speakers express their own views and not Anthropic's.